**Why the polling cursor comes from your clock, not from the data**

Incremental syncs often save the largest timestamp that they received and resume from there. That technique loses data on the Compliance API's remote session list, `GET /v1/compliance/apps/sessions/remote`, which Claude Enterprise organizations use to list sessions such as cloud Cowork sessions (coverage of some products is in beta).

On this endpoint, `updated_at` records when a session's transcript last had activity. The value can lag the activity itself, by 1 hour or more during a long turn. Writes can also land out of order, so one session's time may be stored after another session's later time. A cursor taken from the newest `updated_at` can therefore skip past activity.

The reliable cursor is the start time of your last completed run, moved back about 2 hours. A run is complete only when paging has reached a `null` `next_page` and the transcripts are fetched. The initial listing in the default order counts as a run. If the last completed run began at 15:30 UTC, the next one sends these parameters:

```bash
--data-urlencode "order_by=updated_at" \
--data-urlencode "updated_at.gte=2026-12-07T13:30:00Z"
```

Both lines are needed, because `updated_at.*` filters work only with `order_by=updated_at`. Under that ordering, `organization_ids[]` is the sole additional filter, so `user_ids[]`, `project_ids[]` and `created_at` ranges are ruled out. Violating either rule produces a 400, and these requests have a rate limit of their own.

The overlap absorbs lag but not every gap. In rare cases an activity time is recorded late or never, and the poll misses it without an error. Status changes and deletions never advance `updated_at`, and tag changes can be missed. An occasional listing of every session in the default order belongs alongside the poll. Transcript fetches don't depend on the activity time.